**Architecture decision record: calling Claude from our Go log-analysis service**

**Context.** The service is written in Go and will ask Claude to explain error clusters. One proposal assumed that we could build on the Agent SDK. Another worried that each new Claude model would force a dependency upgrade.

**Findings.**

1. The Agent SDK is not yet available for Go. Anthropic's Go SDK supports the Claude API and offers tool use in beta through `BetaToolRunner`.
2. Naming a newer model does not depend on the SDK version. The string id works for every model on every SDK release, including releases that lack a typed `anthropic.ModelClaude*` constant for it.
3. A client built with no arguments resolves its credentials from the environment. It can use `ANTHROPIC_API_KEY`, `ANTHROPIC_AUTH_TOKEN`, or a profile from `ant auth login`.

**Decision.** We use the Go SDK against the Claude API directly. The dependency is added with:

```bash
go get github.com/anthropics/anthropic-sdk-go/v2
```

The code imports the same path and constructs the client in one line:

```go
import "github.com/anthropics/anthropic-sdk-go/v2"

client := anthropic.NewClient()
```

Models are written as string ids, starting with `"claude-opus-5-6"` for Claude Opus 5.6.

**Consequences.** No design may assume Agent SDK features in Go for now. Any ticket that adds tools must record that `BetaToolRunner` is beta. Each developer provides credentials through one of the three environment sources. An engineer who proposes a typed constant for a current model first checks the SDK release notes to see whether the constant has shipped.